**Q: Isn't Claude Code's `CLAUDE_ENV_FILE` just a static list of names and values? I figured `$PATH` would be taken literally.**

For Bash commands it is shell code. `CLAUDE_ENV_FILE` points to the file where a hook such as `SessionStart` persists environment variables, and each Bash command runs that file's contents before the command itself. A line there can therefore use anything Bash evaluates, including a `$PATH` reference:

```bash
echo 'export PATH="$PATH:./node_modules/.bin"' >> "$CLAUDE_ENV_FILE"
```

PowerShell commands work differently, because PowerShell never runs the file. A line like this one, with its unescaped `$PATH`, causes PowerShell commands to receive none of the variables, while Bash commands still receive all of them.